If a project involves custom video sessions under your own control, or BYOS recording, the Zoom plugin's meeting-bots guide directs you to the Zoom Video SDK. If the goal is instead to enter Zoom meetings that already exist, or to build a bot that transcribes them, the guide, which belongs to the partner-built plugin in anthropics/knowledge-work-plugins, says to pick the Zoom Meeting SDK.